A freelance designer who uses Claude Code for her portfolio site records screencasts of her sessions, and she doesn't want session recaps appearing in them. She has been flipping the toggle in `/config` before each recording and sometimes forgets.

The environment variable `CLAUDE_CODE_ENABLE_AWAY_SUMMARY` overrides whether session recaps are available, and it wins over both the `awaySummaryEnabled` setting and the `/config` toggle. A value of `0` forces recaps off whatever the toggle says, so she starts her recording terminal like this:

```bash
export CLAUDE_CODE_ENABLE_AWAY_SUMMARY=0
claude
```

The variable also works in the other direction. If `awaySummaryEnabled` is `false` and she wants recaps for one terminal session, setting the variable to `1` forces them on. Her everyday toggle can stay where she likes it.